**Context editing: mechanism and price**

Context editing shrinks a long Claude API conversation by clearing older content on the server. Its price is paid in the prompt cache, which restarts at the point of each clear. For that reason a clear should remove enough content at once to make the restart worth it. Recall also needs checking on the eval after the feature is adopted.